**So when launch-your-agent finishes, I have a real agent running in my Console and not just a plan on paper, correct?**

Correct. Anthropic's launch-your-agent skill for Claude Code leaves you with a live managed agent in your Console, built on Claude Managed Agents in your own account. That result consists of an agent, an environment and a graded run, the grading being against your own definition of done. A scheduled deployment is added if your task recurs, so that piece is conditional. Planning material is produced as well, in a `my-agent/` folder, but it comes alongside the live agent.